To get Claude Code commands that commit changes, push them, and open pull requests, look in Anthropic's official plugin marketplace, which is named `claude-plugins-official`. The plugin there that provides those commands is `commit-commands`. You can tell it is working when typing `/` in a session shows an entry such as `/commit-commands:commit`, which follows the `/<plugin>:<skill>` naming form used for plugin skills.